**The `3 PRs` count label**

A label such as `3 PRs` appears at the right edge of a row in Claude Code's agent view (`claude agents`, research preview) when the background session is linked to more than one pull request. The count takes the place of a single number like `#1234`. Its color comes from the open pull request that most needs attention. To list every linked pull request, select the row and press `Space` to open the peek panel.